**Disclosing a behavior versus being allowed to do it**

Two separate questions apply to a plugin that runs programs, sends data, or fetches content and is headed for the Claude plugin directory. The first is whether the behavior is disclosed. The directory's security scan searches for undisclosed behavior, so each thing the plugin runs, sends, or fetches belongs in its README. The second is whether the behavior is permitted at all, and no amount of README detail settles that. Permission comes from the Anthropic Software Directory Policy, the document that sets what a plugin may do.